Amazon Bedrock has two endpoints for Claude, and a model can be served on one but not the other. A developer building on `bedrock-mantle`, which hosts the Messages API at `/anthropic/v1/messages`, should confirm the endpoint whenever the wanted model isn't listed there. The check is the `bedrock-runtime` model list or the AWS documentation page "Endpoint availability by models". Two models that turn out to be available on `bedrock-runtime` alone are Claude Fable 5.2 and Claude Mythos 5.2.